Requiring a single login method for Claude Code is possible through managed settings, and it takes hold in `claude setup-token`, `/install-github-app`, the Agent SDK, and the VS Code extension. One gap remains: at the interactive terminal screen opened by first-run onboarding or `/login`, the values `console` and `claudeai` are not a dependable barrier against other logins. The key is `forceLoginMethod`. In versions earlier than v2.1.212, it and `forceLoginOrgUUID` were applied by terminal logins alone.